**Skills in Claude Code: what they replace**

A developer who works with Claude Code every day tends to type the same instructions again and again: how commit messages should read, which conventions the code follows, what a review should check. A skill removes that repetition. The guidance is written down a single time, in a place that Claude Code reads automatically when a request matches, and it is then applied consistently on every occasion. Nobody has to paste it into each prompt.

The file that holds a skill is called SKILL.md. It needs valid frontmatter, the block of metadata at the top of the file. Writing the file is one step, and verifying that Claude Code loads it is another.

Anthropic's Claude Academy covers this ground in a course named "Introduction to agent skills". Its subject is teaching Claude Code your standards once, by means of skills, so that Claude Code follows them consistently. Three foundational questions are answered in it:

- What is a skill?
- Where do skills live?
- How does Claude Code match a skill to a request?

The third question ties back to the definition above. Because a skill is read when a request matches it, understanding the matching explains when the written guidance comes into play. The course also has a practical side: a learner builds a skill from scratch, gives its SKILL.md valid frontmatter, and confirms that it loads.